# Questions and answers: the order of work in an Agent Skill eval iteration

An iteration is one full pass through the eval loop for an Agent Skill, stored in its own `iteration-N/` directory.

**When do I write assertions?**
Write them after you have looked at the first round of outputs. An assertion is a verifiable statement about what the output should contain or achieve, and you often can't tell what "good" looks like until the skill has run once.

**Are assertions final once written?**
No. While grading, examine the assertions as well as the results, and watch for three faults. Some are too easy and pass regardless of skill quality. Some are too hard and fail even when the output is good. Others are unverifiable, meaning the output alone can't confirm them. Repair these for the next iteration.

**When do I aggregate?**
Wait until every run in the iteration has been graded. Then compute summary statistics per configuration.

**Where do the statistics go?**
They go in `benchmark.json`, which sits alongside the eval directories. For the first iteration of a skill named `csv-analyzer`, the path is `csv-analyzer-workspace/iteration-1/benchmark.json`.

**What does that file contain?**
It has a `run_summary` object with three members. Both `with_skill` and `without_skill` report `pass_rate`, `time_seconds` and `tokens`, each as a `mean` and a `stddev`:

```json
"with_skill": {
  "pass_rate": { "mean": 0.83, "stddev": 0.06 },
  "time_seconds": { "mean": 45.0, "stddev": 12.0 },
  "tokens": { "mean": 3800, "stddev": 400 }
}
```

The third member, `delta`, gives the difference between the configurations for the same three measures as plain numbers. With baseline means of 0.33, 32.0 and 2100, it reads:

```json
"delta": { "pass_rate": 0.50, "time_seconds": 13.0, "tokens": 1700 }
```